Splitting a Claude organization's spend by model, kind of charge and kind of token takes one request with three groupings. Each dimension gets its own copy of the parameter: `group_by[]=model`, `group_by[]=cost_type` and `group_by[]=token_type`. The request goes to `GET /v1/organizations/analytics/cost`, the cost endpoint of the Usage and Cost Analytics API, over the date range already used for the usage read. Adding up `amount` across the rows yields a figure in cents, not dollars, and the result is known as the dollar profile.